An IT contractor for a regional college has to connect a scheduling tool to Zoom, and he would like to study authorization code published by Zoom itself before writing any. The Zoom plugin for Claude, kept under `partner-built/zoom-plugin` in the anthropics/knowledge-work-plugins GitHub repository, tells him where to look. Its oauth skill, in the file `examples/pkce-implementation.md`, refers readers to official Zoom samples for OAuth implementation details and names four repositories:

- https://github.com/zoom/oauth-sample-app
- https://github.com/zoom/server-to-server-oauth-token
- https://github.com/zoom/server-to-server-oauth-starter-api
- https://github.com/zoom/user-level-oauth-starter

All four belong to the `zoom` account on GitHub. The file lists them because it carries no code of its own, and it gives only the URLs without describing what each repository holds. The contractor therefore opens the links one at a time and reads the samples in Zoom's repositories.